`OIDC discovery failed (HTTP 404)` and its variant `(HTTP 405)` are sign-in errors in Claude Desktop on third-party (3P) with an LLM gateway. They mean that the configured `issuer` value is not the issuer base URL. Most often the identity provider's metadata URI, which ends in `/.well-known/openid-configuration`, was pasted in, and that doubles the path. Remove the suffix so that `issuer` reads `https://YOUR_ORG.okta.com`, or the equivalent for your provider.